**The computer use tool after beta**

The computer use tool left beta on the Claude API on August 19, 2026, under the toolset name `computer_toolset_20260801`. It needed no beta header and brought batch actions, meaning several actions in one turn. `zoom` was on by default, and individual members of the toolset could be configured through `configs`. Anthropic kept the earlier beta versions, such as `computer_20251124`, available. Moving an existing integration over is more than a rename, because the request shape and tool handling change.